**Reference: the tools of the Etherscan connector for Claude, grouped by subject**

The Etherscan connector in the Claude marketplace lists 17 tools. Fifteen have names beginning with `get_`, and they fall into four groups.

| Subject | Tools | What Claude can do |
|---|---|---|
| Wallets | `get_native_balance`, `get_token_transfers`, `get_transactions`, `get_internal_transactions` | Look up native coin balances and ERC-20/721/1155 token transfer history for any address, and retrieve normal, internal and token-transfer transaction history |
| Single transactions | `get_transaction_by_hash`, `get_transaction_status`, `get_transaction_receipt`, `get_transaction_receipt_status` | Fetch a transaction by hash and check its status and receipt |
| Contracts | `get_contract_source`, `get_contract_abi`, `get_contract_creation` | Read verified smart-contract source code and ABIs, and find a contract's creator and creation transaction |
| Chain data | `get_logs`, `get_block_by_timestamp`, `get_gas_oracle`, `get_supported_chains` | Query event logs by address and topics over a block range, resolve a block by timestamp, read live gas-oracle prices, and list all supported chains |

ERC-20, ERC-721 and ERC-1155 are token standards. An ABI, or application binary interface, describes how a contract is called, and a hash identifies one transaction.

The wallet, transaction and chain-data groups hold four tools each, and the contract group holds three, which accounts for all 15. The two remaining tools, which do not use the `get_` prefix, are `resolve_ens_name` and `render_etherscan_widget`.